**Q: First .NET project with Claude. What's the shortest route from "here are my two tools" to printing the final answer?**

Create a tool runner and await `RunUntilDoneAsync()`. The tool runner is a beta helper that executes the tools Claude calls and returns their results for you. In the C# SDK, `ToolRunner` takes the request parameters first and your already defined tools as a second argument:

```csharp
var client = new AnthropicClient();
var runner = client.Beta.Messages.ToolRunner(
    new MessageCreateParams
    {
        Model = Model.ClaudeOpus5_6,
        MaxTokens = 1024,
        Messages = [new BetaUserMessageParam { Content = "What's 15 + 27?" }],
    },
    [getWeatherTool, calculateSumTool]
);

var finalMessage = await runner.RunUntilDoneAsync();
foreach (var block in finalMessage.Content)
{
    if (block.TryPickText(out var textBlock))
    {
        Console.WriteLine(textBlock.Text);
    }
}
```

`TryPickText` selects the text blocks from the final message's content.